Invent is the feature of the Adaption plugin for Claude that generates synthetic datasets. It works from a natural language description of the data wanted and needs no seed data. One example prompt in the plugin's Claude marketplace listing is "Generate 1,000 customer service examples with Invent".